An engineer at a firmware company wants an agent to run builds on the lab's own machines, and asks whether that means running Claude there too. It does not. With a self-hosted sandbox in Claude Managed Agents (beta), the work is divided between two sides.

Claude keeps running on Anthropic's side, where it determines which tool to call next. On the company's side runs a worker, a program the engineer operates on their own infrastructure. When Claude calls the bash tool or a file tool, the worker carries out that call on the lab machines and sends the result back. The worker can also serve custom tools, so a tool the team writes for its lab equipment can run in the same place as the build commands.